**When one Claude Code terminal messages another on my laptop, does the text take a trip through Anthropic's servers?**

It doesn't. Between sessions on the same machine, Claude Code hands cross-session messages over a socket that each session has on that machine, and they never pass through Anthropic servers. That per-session inbox is a Unix domain socket on macOS and Linux, including WSL 2, and a named pipe on native Windows. If you'd like a particular session not to receive these messages, set `crossSessionInbound` to `refuse` in settings that apply to it:

```json
{
  "crossSessionInbound": "refuse"
}
```